Adding an image block to a beta messages request in the Claude Java SDK involves beta types: a `BetaImageBlockParam` wrapped by `BetaContentBlockParam.ofImage(...)`. Those class names make `addUserMessageOfBetaContentBlockParams` a tempting guess for the builder method, but it is incorrect. The beta `MessageCreateParams.builder()` accepts its `BetaContentBlockParam` items through `.addUserMessageOfContentBlockParams(...)`.

```java
BetaContentBlockParam image =
    BetaContentBlockParam.ofImage(BetaImageBlockParam.builder()...build());

// on the beta MessageCreateParams.builder():
.addUserMessageOfContentBlockParams(List.of(image))
```